**Idle shutdown for simulators in Claude Code Desktop**

Idle shutdown, on Claude Desktop v19.9903.0 or later, stops a simulator that Claude Code Desktop booted after about 60 minutes without use, once Claude is idle in every local session. A pane showing the device on screen counts as use. If attached devices reach one per 8 GB of the Mac's memory, any but the most recently used can shut down after about 10 minutes without use; a simulator with some iOS services off counts as half. Devices stay running if Device Hub or Apple's Simulator app is running. The iOS Simulator pane is in public beta on macOS.